Nothing carries over between runs of a greenhouse-control agent, so its developer keeps retyping which vents stick and which sensors drift. The agent's commands execute on a computer at the nursery.

Memory stores work in self-hosted sandboxes, the beta Claude Managed Agents feature (header `managed-agents-2026-04-01`) that runs tool calls on your infrastructure. Anthropic stores the memory store. When your worker claims a session from the queue, it downloads the session's memory stores, and the sandbox holds a copy for that session.

Setup involves three jobs: preparing the host, configuring sync, and handling read-only stores and conflicts. One limit affects how the notes get attached. `memory_store` is the only session resource type that self-hosted sandboxes support, and a session that includes a `file` or `github_repository` resource is rejected with a 400 error.